**What goes into `gen_ai.conversation.id` on Claude Code spans?**

*Q: Our trace viewer groups by `gen_ai.conversation.id`. Will a Claude Code session and its subagents land in one group? And does `OTEL_METRICS_INCLUDE_SESSION_ID` control this value?*

They generally won't share one group. On Claude Code v2.1.300 or later, spans from the tracing beta include this OpenTelemetry GenAI attribute. On the main session's spans its value is the session ID, and on a subagent's spans it is that subagent's `agent_id`. The `OTEL_METRICS_INCLUDE_SESSION_ID` setting has no effect on it either way. Two exceptions matter for grouping. Most spans from in-process teammates omit the attribute entirely, and some spans from a subagent or an in-process teammate include the session ID.